A computational immunologist has built a model for her new samples from a pre-trained one and now has to choose training settings. She isn't sure how long to train or how much to regularize when she is only adapting an existing model.

The scvi-tools skill in Anthropic's bio-research plugin gives concrete values in its scArches reference, `scarches_mapping.md`. For an SCVI query model (the model created from the reference for the new data), it fine-tunes like this:

```python
query_model.train(
    max_epochs=200,
    plan_kwargs={
        "weight_decay": 0.0  # Less regularization for fine-tuning
    }
)

query_model.history['elbo_train'].plot()
```

Training runs for at most 200 epochs. Weight decay is set to `0.0` through `plan_kwargs` because the file calls for less regularization during fine-tuning. This step adjusts decoder weights for query-specific effects. To check the training afterward, she plots `query_model.history['elbo_train']`.